**Which config set wins in a rollback of self-hosted Claude Managed Agents, today's files or the ones from before the upgrade? Our team is split on it.**

Start from the pre-upgrade files, because the old server can't start with a setting from a later release. Don't use them untouched, though, since they can give back access that you took away later. Repeat four kinds of change in them:

- **Sign-in issuers:** replace `auth.issuers` with its current value.
- **Removed access:** take out anything the new files don't allow, such as a group's role or an allowed host.
- **Replaced credentials:** update each credential that you replaced during or after the upgrade.
- **Egress gateway:** turn it on if you turned it on after the upgrade.